# Code review: a Claude Code mod that loses half its theme

The submitted JavaScript mod themes the Claude Desktop app's Code tab. Earlier in `register.js`, `theme` is the result of `makeColors`, with `bg-user-message` and `text-user-message` added to `inputs.light` and `inputs.dark`, and `sound` describes the theme's audio.

```javascript
const style = {
  UserMessage: { backgroundColor: '#1d5fd1', color: '#ffffff', padding: 12 },
}

export function register(on) {
  on('session.start', async ($, e, next) => {
    await $.theme.set({ colors: theme, style })
    await $.theme.set({ sound })
    return next(e)
  })
}
```

**Two calls.** The second `$.theme.set` omits `style`, so the style disappears, and the colors go with it. Pass everything at once. Another mod that sets or clears the theme has the same effect, so turn such mods off.

**Shadowed colors.** `color` and `backgroundColor` on `UserMessage` outrank the message colors, so the per-mode bubbles never show. Remove both. The same rule links `AssistantMessage` with `bg-assistant-message` and `text-assistant-message`.

**No fallback.** A refused call sets nothing, and Claude Code versions before v2.1.329 reject calls that include `style` or `sound`. Catch the error and set what remains.

**No diagnostics.** Log the message to the transcript. If it includes `theme.set does not know the attribute "style"`, update Claude Code in that app. If it names a property, as `style.Text.fontSize is a number of points, 11 to 28` does, fix that value.

```javascript
const style = { UserMessage: { padding: 12 } }
const look = { colors: theme }

export function register(on) {
  on('session.start', async ($, e, next) => {
    try {
      await $.theme.set({ ...look, style, sound })
    } catch (error) {
      $.ui.log(error.message)
      await $.theme.set(look)
    }
    return next(e)
  })
}
```